StudyFetch supports learning in over 20 languages, and Anthropic's case study describes the Claude-powered platform as reaching far beyond the US. CEO Esan Durrani said, "Our global expansion happened organically." He explained that when the company saw thousands of requests for multiple language support, it knew it had to serve those students.